Missing context was the weakness of asking an outside chatbot for n8n workflows. Users described an automation to an external LLM in one tab, pasted its suggestion into n8n in another, ran into an error and went round again, since the model could not see what was going on in the tool. Moving the chat into the product, where it knows the state of the user's workflow, makes errors easier to diagnose and suggestions more relevant, according to a Claude customer case study. The product that does this is n8n's AI Workflow Builder.